# Questions and answers: reload messages after a Claude Code plugin install

**My install summary ended with `Run /reload-plugins to apply.` Do I have to type that?**

On Claude Code v2.1.268 and later, no. When the `/plugin` summary ends that way instead of with `Plugin is now active.`, Claude Code closes the panel and runs `/reload-plugins` on your behalf. A response that is still streaming delays the reload until it finishes. You may also see `Plugins changed. Run /reload-plugins to activate.` at the same moment.

**How do I know that the plugin is active?**

Read the reload's output. `Reloaded:` with counts of plugins, skills, agents, hooks, and servers confirms it.

**The line also mentions errors during load. Where are they?**

`N errors during load. Run /plugin for details.` sends you to the `/plugin` panel. Open its **Errors** tab, where each error message is paired with a line of guidance. That tab is worth checking whenever an installed plugin isn't working.

**The reload printed a warning about the cache. Why?**

Adding or removing a plugin MCP server, or the `LSP` tool, would invalidate your prompt cache. For MCP, the message is `This reload changes MCP tools (...) — your next message will re-read the whole conversation instead of using the cache. Run /reload-plugins --force to apply.` For LSP, it starts with `This reload adds the LSP tool` or `This reload removes the LSP tool`.

**What are my options at that point?**

Start a new session, or activate the plugin regardless of the cache:

```text
/reload-plugins --force
```